Which number goes at the top of the write-up? A developer has finished lowering the cost of a Claude-based pet-adoption listing writer, and her log holds a score and a cost for every round.

The headline of an eval-driven cost-reduction search comes from one run: the final joint confirm, Step 5 of the search order. After the prompt climb, she re-samples effort around the chosen point at n>=3 and treats that run as the pre-registered confirm of the full (model, prompt, effort) configuration, on held-out cases if any exist.

The confirm reports against the same three gates used for individual changes. Quality band asks for a held-out score within a named band of the incumbent. Cost margin asks for strictly lower cost beyond a registered margin. Mechanism asks that the predicted cause of the saving appear. All three are registered before the confirm fires.